**Q: I've got eight reviews waiting and not much time. Can I approve all of Claude's drafted replies in one go with the review-reputation skill?**

That isn't how the skill is set up. The review-reputation skill in Anthropic's Small Business plugin has the owner approve public review responses one at a time. Its response-patterns reference explains why, using the same number you have: "A batch approval on eight public responses is how a wrong one goes live." The skill also notes that a public response cannot be taken back. With eight reviews waiting, you would make eight separate decisions, looking at each draft next to its review and choosing to post, edit or skip it.